Every morning Wei's job pulls per-person Claude costs up to the current minute, and the most recent hours always look low. His workaround is to lop an arbitrary few hours off the end of the range.

The legacy Get Per-User Cost endpoint, `GET /v1/organizations/analytics/user_cost_report` (Claude Enterprise plan, API key with the `read:analytics` scope), reports the correct cutoff. Its `data_refreshed_at` field is the timestamp of the export behind the response, and data beyond that watermark is incomplete. For stable results, Wei sets the `ending_at` query parameter to that value or earlier. If a first call returns `2026-09-15T08:00:00Z`, he sends:

```bash
curl -G https://api.anthropic.com/v1/organizations/analytics/user_cost_report \
    -H 'anthropic-version: 2026-10-21' \
    -H "Authorization: Bearer $ANTHROPIC_API_KEY" \
    -d 'starting_at=2026-09-01T00:00:00Z' \
    -d 'ending_at=2026-09-15T08:00:00Z'
```

Late events and reconciliation can still revise values until about 7 days after the usage month ends. New integrations should use `GET /v1/organizations/analytics/cost`.